**Hand-written database addresses and the migration**

To share one database among several apps, a dance-school booking platform put a connection pooler in front of it and typed the connection strings by hand. They work on self-hosted Claude Managed Agents 0.17.0, so the developer sees no reason to revisit them before moving to 0.20.0.

When upgrading from 0.17.0 or earlier, a deployment with a connection pooler or operator-written connection strings must check those strings. Some forms stop the migration, the schema change that's part of the upgrade and can't be undone. Some forms stop the server.

The developer therefore checks each string before the maintenance window. One related 0.18.0 change also applies: PgBouncer in transaction mode, including Azure's built-in one, requires changing how the servers connect before the upgrade, or sessions can end permanently.